**Agent IDs at the authorization server**

Agent IDs are what the authorization server has to allow before a workload authorization grant works. In this beta feature of self-hosted Claude Managed Agents, your server signs a grant, a short-lived JWT that identifies the agent and not a user, and trades it at the authorization server that protects an MCP server. The developer has the authorization server allow the agent's ID plus the ID of each subagent that calls the MCP server, for that MCP server and scope.